To keep her asset inventory current, Fatima logs in to each Linux server at her logistics company and tries to work out which releases of Claude's server-side pieces have been placed there. She keeps three version columns: one for the desktop app and one for each of two programs on the servers.

The first column already answers the other two. Her company runs Claude Desktop on third-party (3P) from the offline installer and uses SSH remote sessions, in which the app puts the remote server and the Claude Code engine on a host. The Claude Desktop version determines the version of both programs.

Fatima can track which Claude Desktop version each user runs. On Linux hosts, the programs are uploaded for each user account and each Claude Desktop version, so two users on different app versions bring the program versions that their own app determines.